A model connected to a Model Context Protocol (MCP) server that keeps its shopping cart in the session cannot open a second cart beside the first, and it cannot go without one. The same holds for a browser or any other session-scoped object, because the count is fixed at exactly one per session. This limit is among the reasons given for removing sessions in SEP-2567, "Sessionless MCP via Explicit State Handles", a Standards Track proposal created on 2026-03-11 that has reached Final status.